An integration engineer for a walk-in clinic has to save a new patient and that patient's first measurement. If the measurement is rejected, he does not want the patient record left behind alone. Either both records are stored or neither is.

A FHIR transaction Bundle gives this behavior. A Bundle groups several entries into one request, and the bundle reference of the `fhir-developer` skill, part of Anthropic's Claude for Healthcare plugin, describes the transaction type as atomic, meaning all-or-nothing. All entries succeed together, or the entire bundle fails. It is meant for related data that must succeed together, and its outcome is a single success or failure. The engineer places the Patient and the Observation as entries in one Bundle marked this way:

```json
{
  "resourceType": "Bundle",
  "type": "transaction"
}
```